`removed` blocks do most of the work in the three-step procedure that ends Terraform's management of a Claude Tag channel while the Slack channel stays in Claude Tag:

1. Put a `removed` block with `destroy = false` where the `anthropic_beta_claude_tag_slack_channel` resource block was.
2. Give each of the channel's `anthropic_beta_claude_tag_bundle_target` resources, if it has any, the same treatment. These attach Claude Tag Bundles, and destroying one detaches its Bundle.
3. Run `terraform apply`.

The Claude Tag API that these resources call is a beta restricted to Claude Enterprise organizations.